**A pairing session: enabling Enterprise Frontier Safeguards in the Claude Console**

Mira is turning on Enterprise Frontier Safeguards (EFS), which is in beta, for a workspace on Claude Platform on AWS. Tomas has done it before.

**Mira:** Our bucket is connected. Which page comes next?

**Tomas:** The same one, Data retention, at `platform.claude.com/data-controls/retention`. You had **Organization** selected at the top to add the bucket, and a key would go there too. Switch to the workspace now.

**Mira:** The **Enterprise Frontier Safeguards** card says **Ineligible**.

**Tomas:** Read the tooltip on the badge. It gives the reason and what to do. Which retention arrangement is this workspace on?

**Mira:** **Legacy ZDR**.

**Tomas:** An existing workspace on Legacy Zero Data Retention always gets that badge. Create a new workspace and select the card while you create it. Our traffic stays on the current workspaces until we finish checking the setup.

**Mira:** What would I have done if the card weren't there at all?

**Tomas:** A hidden card means contacting our Anthropic account team. Contact them before saving if **Safety Case and Transcript storage** doesn't appear, and before connecting another bucket if the Console refuses ours.

**Mira:** Should I save after each setting?

**Tomas:** No. Select the card, then the storage, then a key if we want one, and save once at the end. Stay on the page until then.

**Mira:** I still need to look at the Compliance API.

**Tomas:** Open another tab at `platform.claude.com/data-controls/compliance` and find the **Compliance API** toggle. It has to be on before we send requests, and it has to stay on. Anything we send while it's off might have no Transcript for our team to read, even after someone turns it on.